**I own an organization in Claude for Government, and our tenant has Claude Code turned off. I assumed my organization's settings win for my own members, so can I just enable it for them?**

No. In Claude for Government, an organization cannot turn on a product that the tenant has turned off, so the tenant-level setting would have to change first. That rule covers the three application switches on the admin portal's **Config** page: **Claude Desktop**, **Claude Code** (the command-line tool), and **Claude for Microsoft 365** (the add-in for Excel, Word, and PowerPoint).

When any of these is turned off, the members that the setting applies to can't use that application. The switches affect applications only, not accounts, and they are not a security boundary.